**Why a counter reads 2 after one press in each app**

A Claude Code mod test presses a counter button once with `surface` set to `terminal`, unmounts, and presses it once more with `surface` set to `desktop`. The correct expectation for the saved count is 2 and not 1. The second drawing picks up where the first stopped, because the mod's module isn't loaded afresh for it: every `$.ui.mount` call in a single test runs against the same loaded module.